When a skill or a workflow in Claude Code is reported as disabled, a setting may be responsible. The message identifies it directly: `Workflow "<name>" is disabled via disableBundledSkills` for workflows, or `Skill "<name>" is disabled via disableBundledSkills` for skills. One setting covers both kinds of item even though its name mentions only skills, so `disableBundledSkills` is the place to look in either case.